A support operations manager at a furniture retailer keeps every help article in the company's own content system. Her team wants Zoom Virtual Agent to answer customers from those articles, and she worries that the answers will drift whenever someone edits the originals.

The partner-built Zoom plugin in the GitHub repository anthropics/knowledge-work-plugins has a use case for this problem, titled "Virtual Agent Knowledge Base Sync Pipeline". It is meant for cases where knowledge content lives outside Zoom and must stay synchronized for Virtual Agent responses. The file is `partner-built/zoom-plugin/skills/general/use-cases/virtual-agent-knowledge-base-sync-pipeline.md`. The plugin itself is a Claude plugin for planning, building and debugging Zoom integrations, and it is installed as a local Claude plugin. Her articles stay where they are, and the pipeline carries them into the Virtual Agent knowledge base.